Cloud connectors in Claude Cowork link Claude to files in online services, and their abilities vary by connector. Some are limited to reading and searching. The Google Drive connector can create, share, move and trash files. The M365 (Microsoft 365) connector can create and update files, provided its write tools are turned on for the user's account. Each connector's description, checked when enabling it, confirms what it can do.